Edits to `system` or `tools`, the Claude API request fields holding the system prompt and the tool definitions, are how most input trimming gets done, and they belong in new conversations only, where the harness allows that. A conversation already in flight when the edit deploys restarts its prompt cache. On models that run the preserved-thinking check, which compares the conversation as sent, the thinking blocks in its history also become invalid. One form stays valid: tools declared up front with `defer_loading`, whose definitions load through tool search only when needed.